An audit that is supposed to reach its verdicts from code and traces is spoiled if the auditor sees those verdicts first. In the `examples/support-desk` example, a small support agent with a router and six subagents that each have a known right answer, the verdicts are given away by `examples/support-desk/ANSWER-KEY.md`, `examples/support-desk/single_loop/` and `examples/support-desk/example-run/`. Claude is therefore told not to open them during the audit, and to follow `examples/support-desk/RUNBOOK.md` when someone wants to try the kit. Both instructions come from the CLAUDE.md of Anthropic's single agent loop kit.